**One proxy for the inference endpoint**

When a session in Claude Desktop on 3P needs a route to the model provider or gateway, one proxy is resolved for that endpoint. Its origin is a pinned configuration key (`egressProxyUrl` or `egressProxyPacUrl`) or the OS. Deployed Claude Code managed settings are the alternative origin. This is the rule for inference requests, which the Claude Code engine sends for sessions in both the Claude and Code tabs.